**The MCP "Resource not found" error response**

A "Resource not found" response in the Model Context Protocol (MCP), version 2026-07-28, is a JSON-RPC error that a server sends when a requested resource doesn't exist. In the example below, `error.code` holds the mandatory value `-32602` (Invalid Params), `error.message` describes the problem in words, and `error.data.uri` contains the URI that identifies the missing resource.

```json
{
  "jsonrpc": "2.0",
  "id": 5,
  "error": {
    "code": -32602,
    "message": "Resource not found",
    "data": {
      "uri": "file:///nonexistent.txt"
    }
  }
}
```